A platform engineer named Tomás built a Claude Code slash command that scaffolds new services, and teammates keep running it wrong. They have to type a deployment platform, an environment strategy and a list of features on one line, without seeing what each choice means.

The command-development skill in the plugin-dev plugin (repository anthropics/claude-plugins-official) says some commands need input that simple arguments handle poorly. It names four examples: choosing between multiple complex options with trade-offs, selecting multiple items from a list, making decisions that require explanation, and gathering preferences or configuration interactively.

For these cases the skill recommends using the AskUserQuestion tool within command execution rather than relying on command arguments. Tomás's command fits several of the examples, so he can drop the arguments and have the command's Markdown instruct that AskUserQuestion be used, with each option carrying a description.